Agent Proxy handles credentials for a Claude Tag Google Cloud connection. It exchanges Claude's short-lived identity token for a Google credential and attaches that credential to each request. The attachment happens at the network boundary, outside the sandbox. One limit applies: some Cloud Storage requests don't work through the connection.